`fibery-architect` is one of two components in the Fibery plugin for Claude. According to the plugin's marketplace listing, it designs and builds a ready-to-run Fibery Space for any process, and it does this directly in the connected Fibery workspace. It can also change a Space that the team already runs. Its work covers elements such as databases and fields, links to existing databases, and workflows.